**A colleague told me Managed Agents sessions only work on the direct Claude API. True? And which beta header goes with them?**

That's not correct. Claude Managed Agents sessions are offered on four platforms, in beta on each: the Claude API, Amazon Bedrock, Claude Platform on AWS, and Claude Models on Google Cloud (Anthropic managed). The beta header is `managed-agents-2026-04-01`.

Amazon Bedrock needs extra care. Most of the standard session code samples require changes there, and some parts of the session documentation don't apply at all. If Bedrock is your platform, read the guide titled Claude Managed Agents for Amazon Bedrock before you copy any session code.